Volunteering to take notes, prepare an agenda or facilitate a call gets a newcomer into a Model Context Protocol (MCP) group faster than anything else. To find those calls, check meet.modelcontextprotocol.io, where each group's call is listed. The group's charter gives the name of the Discord channel to enter, and its agenda and notes thread is the one to follow. These steps are how a person joins an MCP working group or interest group.